A price-comparison site checks competitor listings with an hourly agent. The 14:00 check is missing, the 15:00 check ran normally, and the developer expected a second attempt a few minutes after the first one failed.

Rate limiting produces this pattern in Claude Managed Agents (beta, header `managed-agents-2026-04-01`). When the trigger of a scheduled deployment, which creates sessions on a cron schedule, is rate-limited, the platform immediately records a deployment run with the error type `session_rate_limited_error`. No retry follows. The schedule tries again at its next occurrence.

This Python SDK loop confirms the cause:

```python
for run in client.beta.deployment_runs.list(deployment_id=deployment.id, has_error=True):
    if run.error.type == "session_rate_limited_error":
        print(run.created_at, run.error.message)
```

The rule covers session creation only. Rate limits that hit API calls inside a running session are handled by the session itself.